Printing Claude's answer in a Ruby script that goes through Amazon Bedrock takes one client and one call. The class that targets Bedrock's `bedrock-runtime` endpoint in the Anthropic Ruby SDK is `Anthropic::BedrockClient`, and the example constructs it with no arguments.

```ruby
require "anthropic"

client = Anthropic::BedrockClient.new
message = client.messages.create(
  model: "global.anthropic.claude-opus-4-6-v1",
  max_tokens: 256,
  messages: [{role: "user", content: "Hello, world"}]
)
puts message.content.first.text
```

Watch the SDK version with this Claude Opus 4.6 model ID. The latest release sends API version `2026-10-21` by default, and on Bedrock a model numbered 4.6 or lower can answer that with a 400 error. Pin an SDK version from before that change.